# Anatomy of the Cloudflare Worker Sandbox Demo

The anthropics/claude-quickstarts repository includes demos that run managed-agent sessions on infrastructure the developer controls. In these demos a self-hosted environment is a work queue, and each claimed session gets a runner of its own. The variant in `managed-agents/self-hosted-sandboxes/cloudflare-worker/` follows the same pattern as the `cloudflare-containers` variant: a webhook arrives, the queue is drained, and a per-session runner does the work. The difference is that this variant has no container.

A Cloudflare Durable Object takes the container's place. The class `SandboxRunner`, defined in `src/runner.ts`, is instantiated once per session. It runs the TypeScript SDK's `client.beta.sessions.events.toolRunner()` detached with `ctx.waitUntil`. In parallel it heartbeats the lease on the work item, and when the runner exits it force-stops that work item.

The tools that the runner dispatches come from `src/tools.ts`, which implements a fake filesystem inside the isolate. The file contains six `betaZodTool` definitions, written in the same shape that `client.beta.messages.toolRunner` accepts. Five of them, `read`, `write`, `edit`, `glob` and `grep`, operate on a `Map<string, string>` that the Durable Object holds. The sixth, `bash`, is a stub that returns "not available".

Two of the tools have limits built in. Both `glob` and `grep` compile a `RegExp` from text that the model wrote, so the demo caps the length of the pattern and the number of matches.

An agent that has to execute shell commands cannot do so here. The demo's README points such cases to the Containers, Vercel, Modal or Daytona variant, which provide a real shell.